Designers at an architecture firm present drawings over Zoom through an in-house Windows app. Its developer, Hana, sees failures whenever her code touches shared screens or markup, and she wants to tell them apart.

The Zoom plugin's Windows Meeting SDK checklist in `anthropics/knowledge-work-plugins` defines six sharing and view codes:

| Code | Name | Meaning |
|---|---|---|
| 21 | `SDKERR_MEETING_NOT_SHARE_SENDER` | The current user is not the presenter |
| 22 | `SDKERR_MEETING_YOU_HAVE_NO_SHARE` | There is no sharing |
| 23 | `SDKERR_MEETING_VIEWTYPE_PARAMETER_IS_WRONG` | Incorrect `ViewType` parameters |
| 24 | `SDKERR_MEETING_ANNOTATION_IS_OFF` | Annotation is disabled |
| 29 | `SDKERR_NO_SHARE_DATA` | There is no raw data from sharing |
| 30 | `SDKERR_SHARE_CANNOT_SUBSCRIBE_MYSELF` | Cannot subscribe to one's own stream |

Codes 22 and 29 are easy to confuse. The first reports that there is no sharing, and the second reports that sharing provides no raw data.